Switching from SigV4 signing to an API key does not remove a caller's need for AWS STS permissions on Claude Platform on AWS. Either way, the principal must be allowed `sts:TagGetWebIdentityToken` as well as `sts:GetWebIdentityToken`, or its requests end in a 403 `permission_error`. One way to satisfy the requirement without writing STS statements is to attach an AWS managed policy that already contains both actions. Three do so: `AnthropicFullAccess`, `AnthropicLimitedAccess`, and `AnthropicReadOnlyAccess`. Administrator access covers the pair too.